**Who decides on new public surface in the Anthropic Ruby SDK**

A bug fix for the Anthropic Ruby SDK is the wrong place to quietly introduce a new environment variable name, an extra constructor option or another keyword in the `BaseTool` DSL. Each of these expands the public surface, and that decision belongs to the maintainers. Contributors can also expect reviewers to begin, in most cases, by asking "How do we already do this elsewhere?" Both points are made in the CLAUDE.md file of the anthropic-sdk-ruby repository.